**Choose the workspace's key carefully, because it stays**

You already have one encryption key once your Google Cloud Storage bucket is set up for Enterprise Frontier Safeguards (EFS) customer-owned storage, a Claude Platform beta. That key is the bucket's own, and it shouldn't double as the workspace's key. Settle on a separate one before acting, since there is no way back from this step: attaching a customer-managed key to a workspace is permanent.